A privacy counsel sees a tracked gap whose due date has come and gone, yet the report does not mark it red. She wonders whether something is broken.

The gap-surfacer skill in the regulatory-legal plugin of Anthropic's claude-for-legal repository tells Claude never to classify a gap as Overdue on an unverified rule. The 🔴 Overdue label means "we missed a binding deadline," and if nobody has confirmed the rule's status, the deadline may not be binding. A rule counts as unverified when the policy-diff skill set `status_verified: false` because it could not confirm the rule is in force. It also counts as unverified when it is more than 12 months old, or past its applicability date, with no currency confirmation. She should check the gap's entry in `gap-tracker.yaml` and the rule's age before assuming an error.